To keep answers short, a pharmacy stock checker adds a reminder each time it returns inventory data to Claude. The developer puts the reminder at the top of the message and the Claude API responds with a 400 error:

```json
{
  "role": "user",
  "content": [
    { "type": "text", "text": "Answer in one line." },
    { "type": "tool_result", "tool_use_id": "toolu_01", "content": "12 boxes" }
  ]
}
```

In a `user` message that carries tool output, all `tool_result` blocks go first in the content array, and any text follows them. Swapping the order fixes the request:

```json
{
  "role": "user",
  "content": [
    { "type": "tool_result", "tool_use_id": "toolu_01", "content": "12 boxes" },
    { "type": "text", "text": "Answer in one line." }
  ]
}
```

Trailing text is correct when the assistant turn called only client tools, meaning tools that the application runs. If a server tool call is still unresolved, send the results with no text at all.